**We want to try Claude Opus 5.6. Does it come with a retention requirement, and is there a way to run it with zero retention?**

Claude Opus 5.6 requires 30-day data retention, unless your organization qualifies to use the model with Zero Data Retention (ZDR).

One route to ZDR is Enterprise Frontier Safeguards (EFS), the beta offering in which Anthropic doesn't retain your prompts and responses and encrypted safety data goes to storage you own. An organization that is eligible for EFS can use it for Claude Opus 5.6. If you have a Legacy ZDR arrangement, EFS might not be necessary for this model, so check whether you can use Claude Opus 5.6 under Legacy ZDR.